Priya maintains a payments library, and her Claude Code cloud session keeps failing because the build can't download internal packages. She isn't sure which setting to touch and would rather describe the problem than hunt through dialogs.

Claude can work out the change for her. A cloud environment is the configuration a Claude Code cloud session runs in, covering network access, variables, and a setup script. Since hers is a personal environment that already exists, she asks Claude inside a cloud session that uses it:

```text
The build can't reach our package registry. Update this environment so it can.
```

For a brand-new environment the route differs. She would open the **New environment** dialog, select the **Set up with Claude** button, and send the message that comes prefilled. Either way, Claude proposes the settings, and she reviews them before accepting.